**Q: Placement rules for the effort-only system message, please. Short version.**

For per-message effort, the beta Claude API feature (select models, header `mid-conversation-output-config-2026-07-01`) that changes effort mid-conversation, three rules cover placement:

1. Put the `system` message after everything you have already sent to the API. Don't slot it into older history.
2. Leave it in that same position on every later request in the conversation.
3. If it ends up next to another `system` message that has content, both messages must follow the placement rules for mid-conversation system messages.

The first two rules carry a real penalty on models with preserved thinking: inserting the message earlier, moving it, or removing it invalidates the thinking blocks that come after it.